"This page of the session's transcript is too large to read, and retrying will not help." is the first sentence of a 400 `invalid_request_error` message in the Claude Compliance API. It is sent by `GET /v1/compliance/apps/sessions/local/{session_id}/messages`, the transcript endpoint for local sessions, which run on users' machines. The rest of the message tells a client what to change:

```text
If you are reading newest first (order=desc), read this session oldest first instead: omit the order and page parameters, then follow next_page.
```

Because message wording might be revised over time, detect this case through the code `transcript_page_read_limit_exceeded` in `error.details.error_code`.